**Q: When I rewrite the key policy on our in-use AWS KMS key, listing only the Claude workspaces it's attached to today is enough, isn't it?**

Not for a key that already protects data under customer-managed encryption keys (CMEK). The replacement policy needs the statement below so that Anthropic can still decrypt that data, and its condition must list the compartment ID of every workspace the key is attached to or was attached to earlier.

```json
{
  "Sid": "AllowAnthropicCMEKDecryptExistingData",
  "Effect": "Allow",
  "Principal": {
    "AWS": "arn:aws:iam::915198916910:role/anthropic-cmek-client-us"
  },
  "Action": "kms:Decrypt",
  "Resource": "*",
  "Condition": {
    "StringEquals": {
      "kms:EncryptionContext:anthropic:compartment_uuid": ["<COMPARTMENT_UUID>"]
    }
  }
}
```

The statement allows one action, `kms:Decrypt`, for Anthropic's role. Put each compartment ID, past and present, into the array in place of `<COMPARTMENT_UUID>`.